Kwame handles IT purchasing for a chain of language schools, and the computers he has bought over the years are a mix. Most are ordinary 64-bit desktops, a few classrooms still run older 32-bit machines, and the newest laptops have ARM chips. A developer proposes a custom Windows video app for lessons, and Kwame asks which processors it can target.

The proposal rests on the Zoom Video SDK for Windows. The `video-sdk/windows` skill in the partner-built Zoom plugin, published in Anthropic's knowledge-work-plugins repository, lists among that SDK's features "Multi-platform support (x64, x86, ARM64)".

Those three names match Kwame's inventory: x64 for the 64-bit desktops, x86 for the 32-bit machines and ARM64 for the ARM laptops. To plan the builds, the developer can follow the skill's links to its Windows guide, `SKILL.md`, and to Zoom's official documentation at https://developers.zoom.us/docs/video-sdk/windows/.